**Does a plan-mode plan survive a summarized Claude Code conversation?**

A plan that Claude wrote in plan mode is available again after Claude Code condenses a long conversation, because Claude Code reads it back from disk. The same reload applies to auto memory, to the CLAUDE.md at the project root and to unscoped rules. The output style and system prompt continue to apply as well. This summarizing of history to fit the context window is called compaction.